**Decision guide: can this tool call be async?**

On the Claude Messages API, with Claude Opus 4.8 or a newer model, an async call is one whose first result is a `tool_result` with `status: "running"`, with the final result sent later. Only some calls qualify. Work through these questions before answering a call with a running result.

*Is the tool a custom tool defined in the request?* This is the basic requirement. If the request has stopped defining the tool, its call can't be async.

*Is it a server tool or a tool of the MCP connector?* Calls to either kind are excluded.

*Is it the wait tool?* Claude calls `wait` to pause until a result arrives, and that call itself can never be async.

*Did Claude's code make the call?* Calls that come from programmatic tool calling are excluded too.

*Is it an Anthropic-schema client tool?* The bash, text editor, memory and computer use tools are examples, and none of their calls can be async. When an agent runs slow commands through one of them, such as a long build through the bash tool, define a custom tool for those commands. Calls to the custom tool can then receive a running result.

*Will the result carry `tool_reference` blocks?* Custom tool search returns them. Such a call can't be async: let the tool finish, then send one final result made up of those blocks and nothing else.

A call that passes every question is eligible. Eligibility pays off for tools that take minutes; for a tool that returns in seconds, an ordinary result is simpler.